**Getting a new project's first threads to come back right**

To have early results match your expectations, try a new Claude Code project on one small piece of real work, or on a thread Claude has suggested, before handing over a batch. A thread is the session Claude starts for a task; open the finished one and look at its report and at the changes on its branch. Ahead of that trial, write down the target branch, the way work gets checked, and the actions needing your approval. That shared brief is called the project instructions. Projects are a public beta for Pro, Max, Ultra, Team, and Enterprise.